**Writing a CI gate for MCP tunnel upgrades. What's the pass condition, and what happens next if we pull from a private registry?**

Pass only when all three artifacts of the Claude Enterprise MCP tunnel release verify with cosign 3 or later: the Helm chart, `tunnel-gateway` and `tunnel-client`, each checked for signature and provenance. If your loop prints one `Verified` line per artifact, the gate needs to count three.

On three, deploy by those same digests, and if you use a private registry, copy the release into it. On two, one or zero, fail the job. A partially verified release shouldn't be deployed, so find and fix the cause of the verification failure first.